**AppTweak API: A Plugin for Coding Agents**

AppTweak API is a plugin made by AppTweak and listed in the Claude marketplace. It serves two purposes for someone working inside a coding agent: exploring the AppTweak API documentation, and executing API requests. A developer who is writing code against the AppTweak API can therefore look up how the API works and send requests to it from the same agent.

The marketplace files the plugin under two categories, Engineering and APIs. Its developer tier is Verified. In the Claude marketplace, that tier is given to plugins that come from developers whose identity Anthropic has verified, so the label describes a check on who made the plugin, in this case AppTweak.

Two components come with the plugin. The first is the AppTweak API MCP, which connects to app.apptweak.com. The second is named apptweak-api-guidance, and it explains the two AppTweak AI plugins and when each one applies.

The listing can be summed up in a few lines:

- **Name:** AppTweak API
- **Made by:** AppTweak
- **Developer tier:** Verified
- **Categories:** Engineering, APIs
- **Included:** AppTweak API MCP (connects to app.apptweak.com) and apptweak-api-guidance

The listing page carries an "Add to Claude" button for adding the plugin.